The write-first rule of a measured latency search governs when decisions get recorded. A measured latency search compares many speed changes to a Claude workload on an eval. Under this rule, the decision rules and the plan go into the report file before the first comparison runs, and each stage's results are written down before the next stage's results are read. The effect is that no rule gets chosen after its result is visible. If a rule has to change later, the reason for the change is written beside it.